After a credential change for a concert venue's stage-equipment assistant, two similarly named stored values sit side by side in each Kubernetes cluster. The developer wants to remove the stale one without guessing.

These are Secrets holding connect tokens for an MCP tunnel in Claude Enterprise, installed with Helm. The name to delete is the one she recorded from `tunnel.connectTokenSecret` in her values before setting the new name there.

Deletion is the last step. Before revocation, this check of what each pod reads must have shown the new name and no other:

```bash
kubectl -n mcp-tunnel get pods -l app.kubernetes.io/instance=mcp-tunnel,app.kubernetes.io/component=gateway \
  -o jsonpath='{..env[?(@.name=="TUNNEL_TOKEN")].valueFrom.secretKeyRef.name}'
```

An install with another name uses it in place of `mcp-tunnel`. Once no install uses the old token, an Owner revokes it. Then, in each cluster that has a new Secret, she deletes the Secret with the recorded name.